**Q: One of my Claude Code sessions launched a program that was calling the Anthropic API fine, and now it gets a 401. We're on a self-hosted runner behind the Agent Proxy. Did our credentials get revoked?**

Not necessarily. On a runner behind the self-hosted Agent Proxy, one cause of a 401 from the Anthropic API in a program that a session started is a stale token: the program read the token, and the session's token refreshed afterward. The program is still sending the value it read earlier. The fix for this cause is to have the session start the program again. A token read before the refresh is only one possible cause of the 401, so if the error persists after the restart, look elsewhere.